Mei has spent months informally helping newcomers to the Model Context Protocol (MCP) find their way, and she is often asked where to report bad behaviour. She would like to turn this side work into something official.

Two work items of the MCP Governance Working Group, which stewards the project's governance documents and contribution culture, match her experience. The group's charter lists formalising the Code of Conduct reporting and handling path, targeted for 2027-03-31, and an onboarding and mentorship culture doc, targeted for 2027-04-30. Both have the status Planning, and both show their champion as TBD, meaning that nobody has been named yet. Mei can express interest in the `#governance-wg` Discord channel or at the monthly working session. She should note that the group's work concerns the documented path; handling individual Code of Conduct incidents is outside its scope.